**Causes of `thread_not_found`**

`thread_not_found`, the 404 error code for a message thread (beta) that the Claude Messages API can't continue, has several causes. Three of them:

- The thread expired.
- The API didn't store the previous turn, for example because a fallback model wrote it or because it ended in a tool call cut off by `max_tokens`.
- The new messages add something the stored conversation can't take, such as the first image in a conversation that had none.

The error does not identify which cause applied.